To change an existing agent through the Claude Platform's beta Bedrock API, a client sends `POST` to the same path that it would use to fetch that agent with `GET`, namely `/anthropic/v1/agents/{agent_id}`. Making a new agent or listing the existing ones needs no identifier, so both operations use the shorter path `/anthropic/v1/agents`, with `POST` for creation and `GET` for the list.

```
POST /anthropic/v1/agents/{agent_id}   # Update Agent
POST /anthropic/v1/agents              # Create Agent
```